# Review notes on a draft tip sheet for new Claude for Government users

**Draft line 1:** "Claude Desktop always warns you before you run out."

Please correct this. Warnings appear in Claude Desktop 19.56994.0 or later, above the message box in Chat, Cowork and Code. They arrive soon after 90% of the 5-hour limit (sometimes as early as 75%) or 75% of the 7-day limit has been used. During a large task, a user might reach the limit before seeing one. Once a limit is reached, the app states which limit it is and when it resets.

**Draft line 2:** "If the Usage page isn't full, you can send messages."

That is not always true. The page and the warnings both cover personal limits only. On a self-managed seat tier (a seat tier is the allowance package an administrator assigns), the organization also uses a shared credit balance. An empty balance blocks new messages while the page looks fine, and so does reaching a spend cap set by the tenant administrator.

**Draft line 3:** "Find your usage in the app's settings."

Add the version and the browser route. **Settings > Usage** requires Claude Desktop 4.23118.0 or later; there, under **Your usage limits**, **Current session** means the 5-hour window and **Weekly limit · All models** means the 7-day window. The other route is to sign in to the web portal and open the **Usage** tab.

**Draft line 4:** "Attach everything and refine your request as you go."

Reverse this advice to save allowance. Users should paste only the paragraphs they need and tell Claude which section of a long attachment to read. The first message should give the goal, the audience and the length, which avoids repeated exchanges.